An IT administrator named Greta is helping an employee whose laptop has accumulated conflicting tweaks. A configuration file says one thing about speech-friendly output in Claude Code, the shell profile says another, and a launch alias adds an option of its own. Greta needs to know which one wins.

Claude Code has a fixed order for its screen reader mode, the opt-in plain-text interface for tools such as VoiceOver and NVDA. When methods are combined:

1. The `--ax-screen-reader` flag applies over the environment variable.
2. The `CLAUDE_AX_SCREEN_READER` environment variable applies over the setting.
3. The `axScreenReader` setting comes last.

For example, `CLAUDE_AX_SCREEN_READER` set to `0` keeps the mode off even when `axScreenReader` is `true`. When the mode is on, Greta can check the first printed line, which says `on via flag`, `on via env` or `on via settings`.